**Is `log_keys[0]` the active signer? And should I handle an empty list?**

The array is never empty. It comes from `GET /v1/compliance/transparency_log/keys` for the Access Transparency transparency log (beta, Compliance API) and is grouped by algorithm: ECDSA keys come first, then keys of other algorithms. Within each algorithm, the key that signs new checkpoints leads, and the remaining keys follow from newest to oldest. Index 0 is therefore the ECDSA key that signs new checkpoints, but it tells you nothing about other algorithms. To find the current `ml_dsa_65` signer, for example, look for the first entry that has that `algorithm`.